Each entry in `verdicts` records a separate judgment on one flagged message when responding to a Safety Case through Anthropic's Safety Cases API (beta). The list is optional. An entry holds the message's `item_id`, a `determination`, and a `policy_category`, which is a category or `null` and must be `null` whenever the determination is `no_violation`. An entry that clears a message looks like this:

```json
{
  "item_id": "msg_01XFDUDYJgAACzvnptvVoYEL",
  "determination": "no_violation",
  "policy_category": null
}
```